Two widgets on an orchestra's staff dashboard disagree. The librarian's overall card shows fewer chat messages than the card for one project. Both call List User Activity in the Claude Enterprise Analytics API, and only the second filters by `project_id`.

This result is possible under the project fix scheduled for November 24, 2026, which was to count most project chat messages that had been missed. With the filter, `message_count` can be higher. Without it, some of those messages count in `chat_cowork_unified_metrics.sessions.message_count`, so a user's chat `message_count` can be higher with the filter than without.

Filtered results could shift in other ways: a higher `distinct_conversation_count`, a later `last_activity_date`, and more users. The fix applied to data for November 20, 2026 (UTC) and later, without recounting earlier days. The developer should stop treating the unfiltered chat count as a ceiling.